`linkedin-link-commentary-post`, a skill in the Claude marketplace plugin LinkedIn Posts Skills - Automations.app, drafts LinkedIn commentary on a real article, resource or news item. Its listing describes two requirements of the draft: the facts taken from the linked item are distinguished from the author's own analysis, and the link destination is verified.